**Disagreements with MCP role-holders: escalation path**

A disagreement with a WG Lead (working group lead), with an IG Facilitator (interest group facilitator) or with a Maintainer decision in the Model Context Protocol (MCP) project escalates first to a Core Maintainer and second to a Lead Maintainer. The response time is 7 business days. A disagreement among Core Maintainers goes to a Lead Maintainer, has no second escalation, and carries a response time of 10 business days.